**Q: My Claude Code PreToolUse hook reads `tool_input.content` to check edits, and for `Edit` calls I find nothing there. Doesn't an edit send the new file contents?**

It doesn't. `content` belongs to the `Write` tool, which creates or overwrites a file. The `Edit` tool replaces a string in an existing file, so its `tool_input` describes the replacement:

- `file_path`: absolute path to the file being edited
- `old_string`: the text to find and replace
- `new_string`: the replacement text
- `replace_all`: a boolean saying whether every occurrence is replaced

To check what Claude is about to insert, read `new_string`. An `Edit` call's `tool_input` looks like this:

```json
{
  "file_path": "/path/to/file.txt",
  "old_string": "original text",
  "new_string": "replacement text",
  "replace_all": false
}
```

On Windows, `file_path` arrives with backslash separators.